Artifact gap, grader disagreement, harness/infra, structural and variance are the buckets that `/claude-api hillclimb` uses once tuning a Claude-powered app against a fixed eval has stalled. The artifact is the part of the app edited each round. Each bucket carries an action:

- Artifact gap: continue content rounds.
- Grader disagreement: fix the grader, then re-grade every variant from stored outputs.
- Harness/infra: repair the harness and leave errored cases out of the denominator meanwhile.
- Structural: reorganize the artifact.
- Variance: report the best variant so far, and offer more reps (repeated runs) or a different target.